**Q: Before the privacy-legal plugin in claude-for-legal reviews a DPA, I have to tell it whether we're the processor or the controller, right?**

No. The command `/privacy-legal:dpa-review` in Anthropic's claude-for-legal privacy-legal plugin auto-detects whether your company is the processor or the controller. It reviews the data processing agreement (DPA) against your team's playbook, the set of DPA positions written into your practice profile during the plugin's setup interview, and flags deviations from those positions.

```
/privacy-legal:dpa-review
```

As with every output of the plugin, the review is a draft for an attorney to check, not a legal conclusion.